**Flashcards: seven retired Claude model IDs**

**Front:** Which two Claude model families did Anthropic's September 4, 2024 notice address?
**Back:** Claude 1 and Claude Instant. Anthropic notified developers using those models through one shared announcement.

**Front:** Did Claude 1 and Claude Instant retire on different days?
**Back:** No. November 6, 2024 was the retirement date for both families.

**Front:** List the Claude 1 model IDs in that retirement.
**Back:** There were four: `claude-1.0`, `claude-1.1`, `claude-1.2` and `claude-1.3`. Developers were told on September 4, 2024, and the models were retired on November 6, 2024.

**Front:** A configuration file sets its model to `claude-instant-1.1`. What is wrong with it?
**Back:** It names a Claude Instant model that has been retired since November 6, 2024. The same is true of `claude-instant-1.0` and `claude-instant-1.2`.

**Front:** Which model does Anthropic recommend in place of Claude Instant?
**Back:** `claude-haiku-4-5-20251001`, for all three Instant IDs.

**Front:** Does Claude 1 have a different recommended replacement from Claude Instant?
**Back:** It does not. Each Claude 1 version also maps to `claude-haiku-4-5-20251001`.

**Front:** Is `claude-1.3` or `claude-instant-1.2` exempt as the highest-numbered ID in its group?
**Back:** Neither is exempt. Both were retired on November 6, 2024 with the other five.

**Front:** What does "retired" mean for a request to one of these seven IDs?
**Back:** The model is no longer available and the request fails. On the Claude API, the Messages API returns a 404 `not_found_error`.